**Weird one. I'm updating an agent in Claude Managed Agents and getting a 409, but the values I'm sending are identical to what's already stored. Surely a no-op can't conflict with anything?**

It can, if your request includes a stale `version`. When you supply `version` on `POST /v1/agents/{id}`, the API compares that number with the agent's current version and returns a 409 on any mismatch. Matching field values don't exempt the request: the 409 comes back even when everything you send equals what is stored.

For example, you read the agent at version 3, a teammate's update moves it to version 4, and your request carrying `version` 3 fails. To recover, read the agent again with `GET /v1/agents/{id}`, take the current `version`, and retry the update with that number.